**Batch runs, quick looks and uniform filtering of single-cell data**

Several datasets to process in a batch, a quick exploratory pass, a user asking for the "just works" solution, or a standard workflow whose thresholds can be adjusted but apply identically to every cell: each of these points to the same tool. It is `qc_analysis.py`, the complete pipeline for single-cell RNA-seq quality control that the single-cell-rna-qc skill recommends in Anthropic's Bio-Research plugin (anthropics/knowledge-work-plugins).